**`owner_type="organization"` and `owner_type="user"`**

`owner_type` narrows the marketplace list of the Claude Enterprise Plugins API, `GET /v1/organizations/plugin_marketplaces`, to one kind of owner: `organization` or `user`. Left out, the list mixes the organization's marketplaces with members' personal ones. A `source` filter is available as well. Results are sorted by `created_at` descending, and `limit` ranges from 1 to 1,000. In Python:

```python
client = anthropic.Anthropic()

personal = client.organization.plugin_marketplaces.list(owner_type="user")
```